**`is_error: true` for failed computer actions**

`is_error: true` marks a `tool_result` as the report of a failed action in Claude Platform's computer use toolset (`computer_toolset_20260801`). The result goes in a `user` message, gives a short description in `content`, and includes `"toolset_name": "computer"` like any other member result. A failed screen capture is reported as follows:

```json
{
  "role": "user",
  "content": [
    {
      "type": "tool_result",
      "tool_use_id": "toolu_01A09q90qw90lq917835lq9",
      "toolset_name": "computer",
      "content": "Error: Failed to capture screenshot. Display may be locked or unavailable.",
      "is_error": true
    }
  ]
}
```